### Raw request and response for a bug report

**Question.** A teammate wants "the actual HTTP traffic" for a Claude API call that gets rejected. Must I rebuild it by hand from my Go params?

**Answer.** No, the error value can produce it. In the Anthropic Go SDK, a non-success response comes back as `*anthropic.Error`, which has two methods for debugging. `DumpRequest(true)` returns the serialized HTTP request, and `DumpResponse(true)` returns the serialized HTTP response. Convert each result to a string to print it:

```go
var apierr *anthropic.Error
if errors.As(err, &apierr) {
	println(string(apierr.DumpRequest(true)))
	println(string(apierr.DumpResponse(true)))
}
```

Both methods belong to `*anthropic.Error`, so they are available when the API sent back an error status. A failure to connect has a different error type and won't enter this branch.